Three skills in Claude for Manufacturing, `breakdown-diagnosis`, `daily-production-report` and `data-consolidate`, use maintenance data. When the plant's maintenance system (its CMMS) has no live connector, they read an exported file instead. So that IT knows exactly what to produce, the onboarding interview guide of this Anthropic plugin includes a ready specification to hand over, the maintenance export spec.